**Registering GitHub Actions for workload identity federation**

Before a federation rule can match tokens from GitHub Actions, the Anthropic organization needs GitHub Actions registered as an issuer. The URL to register is `https://token.actions.githubusercontent.com`, and the `jwks` value is `{"type": "discovery"}`. Authenticate with an `org:admin` OAuth token, then use the Claude Admin API from the Python SDK (releases since August 26, 2026):

```python
issuer = client.beta.organization.federation.issuers.create(
    name="github-actions",
    issuer_url="https://token.actions.githubusercontent.com",
    jwks={"type": "discovery"},
)
```

This workload identity federation (WIF) step lives at `federation.issuers.create`.